**Q: Which URLs do I enter in my app's Feature tab in Zoom Marketplace when I'm developing a Zoom App locally?**

Start from the HTTPS URL that ngrok gives your local server, then open your app at marketplace.zoom.us. The Debugging Guide in the Zoom plugin for Claude (`zoom-apps-sdk` skill, Anthropic's knowledge-work-plugins repository) gives these values.

Under Feature tab -> Zoom App:
- Home URL: `https://xxxxx.ngrok.io`
- Share URL (optional): `https://xxxxx.ngrok.io`

Under Feature tab -> OAuth Redirect URL:
- Redirect URL for OAuth: `https://xxxxx.ngrok.io/auth`
- Add Allow List: `https://xxxxx.ngrok.io`

Of these four, only the OAuth redirect adds a path, `/auth`. The others take the ngrok URL as it is, and the Share URL can be left out.